An HR lead at a growing company watches new hires spend their first days asking colleagues where documents live and how processes work. She wonders whether an assistant that answers questions from the company's own workspace would get used by people who have just arrived. Anthropic's customer story on Notion speaks to this. Notion's AI features are powered by Claude, and they include Enterprise Search, which answers questions from a team's whole knowledge base and connected apps. Simon Last, the Notion co-founder leading its AI efforts, said the assistant proved especially valuable for onboarding. "When someone new joins the company, they use it 10-20 times daily," he said. He added that Notion gets consistent feedback that it is "amazingly useful for the first few weeks." The usage range and the feedback are Last's account, and his claim of value centers on a newcomer's first weeks.